No setup step stands between a working Claude integration and its first PDF. A developer who already calls the Messages API adds a `document` content block to a user message, and any Claude model can process the file, subject to the request limits and to the source types that the platform accepts. Managed Agents likewise has nothing to enable on the platforms that offer PDFs through it. Claude Platform describes this state of PDF support, for both APIs, as "always on".